Someone preparing to launch a product in the fourth quarter may ask Claude many questions and request many drafts that all depend on the same background: what the product does, how it compares with competitors and which messaging ideas have come up. Uploading the specs, competitive analysis and messaging brainstorming notes once makes them available to every chat in the same workspace, with no need to upload them again. The Claude feature that fits this need is a project, in this case one set up for the Q4 product launch.